**Q: I'm building an iPhone app that talks to Claude. Do I have to stand up my own backend just to hide the API key?**

Not necessarily. App Attest is an authentication method for iOS and macOS apps that call the Claude API directly from the device. Each installation uses Apple's App Attest service to prove that it is a genuine, unmodified build of the app you registered. Anthropic then gives that device a short-lived access token, and usage made with the token is billed to your workspace. No API key goes into the app, and you have no proxy to operate. Apps use it through the Claude for Foundation Models Swift package, which is in beta and requires the OS 27 betas.